**Stepping a tool runner one turn at a time in Ruby and Go**

The tool runner, a beta feature of the Claude API SDKs, repeats a cycle of sending a request, running the tools Claude calls, and appending the assistant message and tool results. The Ruby and Go SDKs both offer a method that advances this cycle on demand, leaving your code free to adjust things between steps.

In Ruby that method is `next_message`. When it returns, the turn's assistant message and tool result are already in the history. Between steps, `feed_messages` inserts follow-up messages and `runner.params.update(...)` edits request parameters in place. The example uses Claude Opus 5.6 and a tool class `GetWeather` defined elsewhere.

```ruby
runner = client.beta.messages.tool_runner(
  model: Anthropic::Model::CLAUDE_OPUS_5_6,
  max_tokens: 1024,
  max_iterations: 10,
  tools: [GetWeather.new],
  messages: [{role: "user", content: "What's the weather in San Francisco?"}]
)

message = runner.next_message
runner.feed_messages({role: "user", content: "Also check Boston."})
runner.params.update(max_tokens: 2048)
runner.run_until_finished
```

Taking over message history means the runner stops appending a turn for you. The `feed_messages` call above does not cause that, because it sits outside any iteration block. Takeover in Ruby occurs when you call `feed_messages` or reassign `runner.params[:messages]` from within an `each_message` or `each_streaming` block.

Go's counterpart is `NextMessage(ctx)`. You build the runner with `client.Beta.Messages.NewToolRunner(...)`, passing an `[]anthropic.BetaTool` slice and an `anthropic.BetaToolRunnerParams` value that holds `BetaMessageNewParams` and `MaxIterations`. A `for` loop then steps it until no message comes back:

```go
for {
	message, err := runner.NextMessage(ctx)
	if err != nil {
		log.Fatal(err)
	}
	if message == nil {
		break // conversation complete
	}
	runner.Params.MaxTokens = 2048
}
```

The assignment to the public `Params` field applies to the next API request.